Retrying every 503 blindly wastes requests on some Compliance API deletes. When a delete of a project in the new projects experience, or of one of its files, fails with `error.details.error_code` equal to `deletion_not_run`, a repeat either gets the identical response or is worth sending with exponential backoff, possibly over a long stretch. The response states which: `false` rules out a retry and `true` invites one, in the `x-should-retry` header.